`docker compose logs migrate` displays the output of `migrate`, a container in the self-hosted Claude Managed Agents Compose stack that runs one time and creates the database tables. The server depends on that run: it starts only after `migrate` has exited with status `0`. For that reason, this log is the place to look when the server in the development-only stack never comes up.

```bash
docker compose logs migrate
```